Daniel handles docketing at a small firm and asks Claude, through its Westlaw research connection, for the last day a filing can be made. His supervising attorney adds a second question: will the client win? The `cocounsel-legal:deep-research` skill of the CoCounsel Legal plugin treats both as out of scope of Westlaw Deep Research.

The first is a calculation, and the skill's own example reads "What is the last possible filing date if…?" The second is an outcome prediction. These two categories differ from the rest of the skill's exclusion list. Other excluded requests come with a named alternative, such as Litigation Analytics on Westlaw or CoCounsel, while calculations and outcome predictions have none. The skill gives Claude only the statement that the request is out of scope of Westlaw Deep Research.